**When the registry token keeps expiring**

Marguerite supports a team of mobile developers whose private registry issues tokens on request, and each token is short-lived. She pasted one into the download headers for their Claude Code plugin archives, and now she edits the file whenever it goes stale.

A fixed `headers` value suits a stable credential. For a value that expires, Claude Code offers `headersHelper`: a command set in place of `headers`, either on the marketplace's `url` source or on a plugin's entry in `marketplace.json`. Claude Code executes the command, reads the JSON object it prints, and sends that object as the headers for the place where the command was set.

Marguerite writes a script that asks the registry for a token and points to it:

```json
"headersHelper": "/opt/bin/mint-registry-token.sh"
```

Her team needs Claude Code v2.1.238 or later for `headersHelper` to work.